**Why routing hints don't arrive at a custom base URL**

A proxy that rejects unknown headers would fail the request, so Claude Code withholds its gateway hint headers (routing facts available from v2.1.273) from a custom base URL by default. Amazon Bedrock, Google Cloud's Agent Platform, Microsoft Foundry, Claude Platform on AWS, and any other backend also need an opt-in, whereas a direct Anthropic API connection gets the hints automatically. One variable governs this, with `1` to opt in and `0` to turn the hints off everywhere: `CLAUDE_CODE_GATEWAY_HINT_HEADERS`, shown here in managed settings.

```json
{
  "env": {
    "ANTHROPIC_BASE_URL": "https://llm-gateway.example.com",
    "CLAUDE_CODE_GATEWAY_HINT_HEADERS": "1"
  }
}
```